**What `output_config.format` switches on in a Claude Messages API request**

`output_config.format` is the request setting for structured outputs, the feature that gets Claude's response to follow a JSON schema. Its value is an object with two fields: `"type": "json_schema"`, and `schema`, which holds the schema itself. The result arrives as text in the response's `content` array, and you take it from the last `text` block once `stop_reason` reads `end_turn`. Any other stop reason means the JSON can be absent or only partly written.

```json
{
  "output_config": {
    "format": {
      "type": "json_schema",
      "schema": {
        "type": "object",
        "properties": { "title": { "type": "string" } },
        "required": ["title"],
        "additionalProperties": false
      }
    }
  }
}
```